Two teams at a smart-home company share one assistant design, one coding in TypeScript and the other in Python. Both want to veto an "open the garage" request after Claude proposes it, and only the TypeScript veto works.

What they attempted is a take-over in the Claude API SDK tool runner (beta): the code inspects the tool call in the yielded message, then sends the assistant message and a `tool_result` for every call itself. Support differs by language. A take-over can stop the function in TypeScript, Java, PHP and Ruby. In Python and C# the function runs anyway, and Go offers no take-over.

The Python team should move the check inside the tool function and return a "user declined" result, which works in every SDK. Teams using a take-over should limit the number of turns. For human approval, the manual agentic loop is the recommended design.